Out of habit, Tomás wrote a loop for his inventory tool that fetches results batch by batch until the cursor runs out. When he pointed it at the workspaces of a Claude API federation rule, the loop always finished after one request, and he suspected missing data.

No pages are being skipped. The List Federation Rule Workspaces endpoint, `GET /v1/organizations/federation_rules/{federation_rule_id}/workspaces`, returns all workspace enablements in a single response. It accepts the `limit` and `page` query parameters, but they have no effect, and `next_page` is always `null`. Tomás can replace the loop with one call, made with an `org:admin` OAuth access token, and read the `data` array. The response holds explicit per-workspace enablements only; a rule's `applies_to_all_workspaces` or legacy single `workspace_id` has to be checked on the rule itself.